**Q: My Ruby script needs to ask Claude something via Bedrock and print the answer, but `message.content` is a collection of objects, not a string. What's the idiom?**

Select the text blocks by class and take the first: `message.content.grep(Anthropic::Models::TextBlock).first`. Here is the whole flow in the Ruby SDK for Claude in Amazon Bedrock, on the `bedrock-mantle` endpoint, using Claude Opus 5.5:

```ruby
require "anthropic"

client = Anthropic::BedrockMantleClient.new(aws_region: "us-east-1")

message = client.messages.create(
  model: "anthropic.claude-opus-5-5",
  max_tokens: 1024,
  messages: [{role: "user", content: "Hello, Claude"}]
)

text_block = message.content.grep(Anthropic::Models::TextBlock).first
puts text_block.text if text_block
```

`Anthropic::BedrockMantleClient.new` takes the region as `aws_region:`, and `client.messages.create` accepts `model:`, `max_tokens:` and `messages:`. The trailing `if` skips printing when no text block was found.